In a config file for a warranty-claims bot on Claude Haiku 5.5, someone typed from memory a setting meant to choose between failing loudly and carrying on when old turns were edited. A reviewer wants the exact spelling.

The setting belongs to preserved thinking, under which a replayed `thinking` block must match the system prompt, tools and messages that preceded it. The field sits inside `thinking.block_binding`, is named exactly `prefix_mismatch_behavior`, and takes one of two values. `"error"` fails the request on a mismatch. `"drop_block"` lets it proceed and loses the reasoning after the edit point.

```json
"thinking": {"type": "adaptive", "block_binding": {"prefix_mismatch_behavior": "error"}}
```

The object is in beta and needs the header `anthropic-beta: thinking-binding-controls-2026-08-01`. Without that header, the Claude API currently returns a 400.